**Which endpoint and header give Claude Tag spend per Slack user?**

*We're on Claude Enterprise and I already have a `read:analytics` key. What exactly do I call to get Claude Tag costs per Slack user?*

Call `GET /v1/organizations/analytics/cost`, the cost endpoint of the Usage and Cost Analytics API, and put `claude_tag_user_id` in the `group_by[]` parameter. In the query string that looks like this:

```
group_by[]=claude_tag_user_id
```

The endpoint is in beta, so every request has to carry the beta header, including the follow-up requests you make for later pages of results:

```
anthropic-beta: analytics-usage-cost-2026-08-24
```

Each row in the response then belongs to one attributed Slack user, or to a null value for spend that couldn't be tied to a person.